**Small details in a large image: give Claude a closer look**

Picture a wide floor plan where the answer sits in one labeled corner. Claude Opus 4.5 and Claude Opus 4.6 already handle images better than previous Claude models, yet performance can climb further when the model is able to focus on the relevant area. Evaluations on images improved consistently in testing once that closer view was available. Two mechanisms provide it: a crop tool or an agent skill. For the first, Anthropic's cookbook holds a ready recipe at https://platform.claude.com/cookbook/multimodal-crop-tool.